**Activating the LSP tool in Claude Code**

The LSP tool, Claude Code's link to a running language server, is inactive until you install a code intelligence plugin for your language. Setup has two parts. Claude Code takes the language server's configuration from the plugin, and you install the server binary yourself. Cloud sessions are an exception: Claude Code doesn't start plugin language servers there, so the LSP tool stays inactive in them.